**Levers in `/claude-api hillclimb`**

A lever is a part of a Claude-powered app that the `/claude-api hillclimb` workflow may edit as it repeats its loop of running a fixed eval, reading the failures and changing something. The workflow offers five: the system prompt; a specific skill or instruction file the agent reads; tool descriptions; model choice or API parameters (`effort`, `thinking`, `max_tokens`); and the agent loop or harness code itself. A sixth answer opens all of them together, meaning whatever moves the target metric. The user's choice is recorded, and it defines what gets edited in each round.